On Monday, several staff at a logistics company report that the onboarding workspace in Claude has vanished for them, although nobody removed them. Helen, the organization's Owner, had disabled sharing company-wide on Friday. She switches it back on, but the complaints continue.

The workspace was a public project, meaning everyone in the organization could view and use it. On Claude's Team and Enterprise plans, turning off project sharing for the whole organization makes public classic projects private. People who had access only because a project was public lose it. Turning sharing back on does not reverse this, and those projects stay private. With public projects and sharing enabled, the project's creator can open it, click "Share", and select "Everyone at [your organization]" under General access to make it public again.